Deciding which Claude API cost change deserves attention first requires a size for each candidate, and that sizing happens ahead of any code change. How precisely the size is stated depends on whether usage and cost reports, application logs or a bill total, or only the code were available, so that an estimated figure is never presented like a measured one. These sizes are the levers' savings ceilings, and ordering by them is ranking the levers.